**Q: What happens on the very first Claude API request with caching enabled, when nothing has been cached yet? Does it fail?**

It doesn't fail; the full prompt simply gets processed. Whenever a request has prompt caching enabled, the system first checks whether the prompt prefix, up to the cache breakpoint (the point where the cached portion ends), is already cached from a recent query. If a match exists, the cached version is used, which cuts processing time and cost. If none exists, as on your first call, the system processes the whole prompt and caches the prefix once the response starts. A later request that shares the prefix can then find it in the cache.